A UX designer is planning an agent feature and assumes the chat box will be where nearly all the activity happens. Notion's experience with Claude agents points elsewhere. According to Notion product manager Eric Liu, three weeks after the launch of External Agents, the feature built on Claude Managed Agents, 90% of the turns with Claude in Notion were automations and not direct chat. They were triggered on a Notion page, by a Slack message or by a scheduled run. Liu said the wrapper Notion built around Claude for automations was what resonated with customers. He added that Notion's top workspaces used it for multiplayer workflows, with three or four agents running dozens of threads per day, mainly through automations. On that evidence, the designer has reason to give triggers serious design attention.